**I remember the workspace idle limit on Compose being a fixed week. Is it really hardcoded?**

Seven days is the default, and you can change it. On a Docker Compose deployment of self-hosted Claude Managed Agents, the idle limit for sessions' `/workspace` volumes is set by `CMA_SANDBOX_WORKSPACE_KEEP` in the `.env` file.

The value matters when you pause an agent, because idle time can keep counting during the pause. After you unpause, the next check, hourly or at a restart, can delete any volume that is past the limit. This variable is the Docker Compose setting. On Kubernetes, the relevant setting is `dispatcher.retentionDays`.